**Does this belong in every deploy?**

A cautious developer at a ski resort, building a bot that rewrites snow reports for the website, placed a service-enabling command in the deploy script so that it runs on every release. She wonders whether that is necessary and how to tell that it worked.

For Claude Models on Google Cloud (Anthropic managed), enabling the two required services is a one-time step for each project, so the command can leave the deploy script:

```bash
gcloud services enable claude.googleapis.com \
  anthropic-managed-claude.cloudpartnerservices.goog \
  --project=my-project-id
```

She substitutes her own project ID for `my-project-id`. The Claude page in the Google Cloud console and **APIs & Services** can also enable both.

To verify, she lists what is enabled and looks for both names in the output:

```bash
gcloud services list --enabled --project=my-project-id
```